**Replacing a monthly cost spreadsheet**

Every month Farah, who administers Claude Enterprise at a consultancy, assembles a spreadsheet of who used how much and what it cost. She would prefer a Ruby script.

Version 1.75.0 (2026-09-30) of the Anthropic Ruby SDK fits, because it added per-user usage and cost reports to the Admin API analytics. In that release the Admin API also gained Claude Enterprise analytics, spend limits, RBAC (role-based access control) groups and roles, and Plugins and Plugin Marketplaces. It allowed removing a plugin's org-wide installation setting, and the Organization API endpoints became generally available.

To list spend limits beside the costs, Farah needs version 1.76.0, released the same day, which added the list spend limits endpoint. Generally available methods for analytics, spend limits and RBAC followed in version 2.4.0 (2026-11-02).